**How to expose a callable tool from a TypeScript MCP server**

To give a language model a function it can call through the Model Context Protocol (MCP), a TypeScript server supplies three things: a name, an object describing the tool (title, annotations, description, input schema and output schema), and an async function that does the work with the input fields. All three go, in that order, to `registerTool` on the server instance. The weather example exposes its alerts tool this way; `weatherToolAnnotations` holds hints for hosts and `alertsOutputSchema` defines the result's shape.

```typescript
server.registerTool(
  "get_alerts",
  {
    title: "Get Weather Alerts",
    annotations: weatherToolAnnotations,
    description: "Get weather alerts for a US state.",
    inputSchema: z.object({
      state: z.string().length(2).describe("Two-letter US state code (e.g. CA, NY)"),
    }),
    outputSchema: alertsOutputSchema,
  },
  async ({ state }) => {
    // ...
  },
);
```